Months ago, a developer at a translation agency put an `export ANTHROPIC_API_KEY=...` line in his shell startup file for a side script and forgot about it. Now he manages the agency's Claude agent with the Anthropic Terraform provider (in beta), and his fresh login seems to have no effect.

At a terminal, the provider authenticates through the `ant` CLI. Running `ant auth login` saves the login in a profile, which is a named configuration file, and the provider uses that profile. An exported `ANTHROPIC_API_KEY` overrides the login, however, and so does an exported `ANTHROPIC_AUTH_TOKEN`. His old variable was winning.

The remedy is to remove whichever variable the shell exports:

```bash
unset ANTHROPIC_API_KEY
unset ANTHROPIC_AUTH_TOKEN
ant auth login
terraform plan
```

With neither variable exported, nothing from those two overrides the saved profile.